**`file_upload` and the other opt-in members**

`file_upload` is one of four members of the Claude API's browser use tool that stay hidden until enabled; the others are `read_console`, `read_network` and `javascript_exec`. Enabling happens in `configs`:

```json
{
  "type": "browser_toolset_20260801",
  "configs": { "file_upload": { "enabled": true } }
}
```

It sets the files on a referenced file-input element. They come from `paths`, on the filesystem of your executor (the code running the browser), from `document_ids`, which your application has staged, or from both. At least one is required. Leave `file_upload` disabled unless you need it.